One unmet prerequisite out of four is enough to hold a supplier bid back. The prerequisites concern cost comparability, supplier approval, delivery, and technical and quality terms, and a bid that misses any of them has its open item named. The buyer's own approval stands apart from this test: it does not count toward readiness and goes on record only once the buyer gives it. In Claude for Manufacturing's supplier-quote-request skill, the bid that falls short is labelled "provisional" and the bid that meets all four is "ready for buyer review".